The Zoom plugin's Video SDK triage intake, a reference in this partner-built Claude plugin, opens with two questions. The first is which platform is in use, chosen from `web`, `react-native`, `flutter`, `ios`, `android`, `windows` or `linux`. The second is the UI approach. An app either uses the UI Toolkit, whose package is `@zoom/videosdk-zoom-ui-toolkit`, or has a custom UI built on direct SDK APIs.